A developer who maintains a small web shop's codebase spends most of her day in Claude and wonders whether she can handle testing there too, from planning the checks to keeping them current as the code changes. The Claude marketplace has a listing that addresses this: TestChimp MCP, found at claude.com/marketplace/plugins/testchimp-mcp. The listing describes TestChimp as a QA (quality assurance) platform built for coding agents, and its one-line summary reads "QA platform for coding agents: plan, write, run and maintain tests from Claude." All four activities she cares about are named there. To start, she opens that marketplace page and uses its "Add to Claude" link, which opens in a new tab.